**Our login server is on the public internet, but it only accepts traffic from approved source IPs. Since it's not internal, can the tunnel ignore it?**

That depends on whether the allowlist blocks Anthropic. On a Claude Enterprise MCP tunnel, the OAuth authorization server needs its own route (a name mapped to its URL in the tunnel stack) for sign-in in either of two cases: it's inside your network, or its source-IP allowlist blocks Anthropic. Yours may fall under the second. If it does and no route to it exists yet, skip the standard steps for adding a custom connector in claude.ai and set up OAuth sign-in through the tunnel in their place.